`morning-plant-pulse`, a skill in the Claude for Manufacturing plugin, begins by joining last night's planning, production and maintenance exports and flagging mismatched keys by class. From the joined data it computes output against plan and OEE (overall equipment effectiveness), with the three OEE components shown separately. Downtime is ranked two ways, by minutes and by frequency. The skill also prices the losses in dollars and lists the exceptions that need a decision today.